Defining a metric such as revenue or active customers, describing tables, and verifying the definitions against real questions are all part of setting up and curating a semantic layer, meaning a shared set of definitions over a business database. Users can do this through Motley AI, a plugin in the Claude marketplace. A user must hold the editor role in order to edit semantic definitions.